**Q: Built a design Skill in Claude. How do I tell if it's doing anything? Also, new work only?**

A side-by-side test shows the effect. Ask Claude for one output in two versions, the initial functional one and the elevated one that results from the Skill's refinement process. For example: "Let's test this skill. Create a quarterly performance dashboard. Use the design elevation process and show me both the initial functional version and the elevated result so I can see the difference." The Skill isn't limited to new pieces. You can use it to evaluate and enhance existing work, and Claude can recreate that output by applying the techniques integrated into the Skill.